**Q: My destroy of some Anthropic External Storage was refused, and now I see `removal_started` set to true. What does that mean, and can I back out?**

You can't back out. On External Storage in the `draining` status, a refused delete can start a removal that cannot be undone. The Anthropic Terraform provider reports this on `anthropic_beta_external_storage` through `status.draining.removal_started`, a Boolean that is true once a delete has started removing the storage.

Storage in that condition can't be attached any more. Running another Terraform destroy finishes the removal. A refused delete on `draining` storage is therefore not always harmless, even though the destroy itself failed.